The nav-tieout component of the Statement Auditor plugin, listed in the Claude marketplace, ties an LP statement to the fund's NAV pack. It does so by recomputing the LP's capital account from the NAV components and flagging any line that doesn't agree. According to the plugin's listing, nav-tieout is to be used before LP statements are distributed.